Which Ruby call covers which job when working with Claude API Message Batches? Submitting requests is `create`. Checking on a batch is `retrieve`. Stopping one is `cancel`, and seeing the batches that exist is `list`. Reading the output is the call whose name is easy to guess wrong: the Claude Ruby SDK has no `batches.results`, and the method to use is `results_streaming`. All five share one receiver, `client.messages.batches`.

```ruby
client.messages.batches.results_streaming(batch.id).each do |entry|
  puts entry.custom_id
end
```